A status of 200 together with a body like the following tells a Claude API client that a user has been added to a Workspace:

```json
{"type": "workspace_member", "user_id": "user_01WxYzAbCdEfGhJkMnPqRsTu", "workspace_id": "wrkspc_01AbCdEfGhJkLmNpQrStUvWx", "workspace_role": "workspace_admin"}
```

The two sample identifiers differ in prefix: `wrkspc_` opens the Workspace ID and `user_` opens the user ID. This is the success response of the beta Create Workspace Member endpoint, `POST /v1/organizations/workspaces/{workspace_id}/members`.